The CloudBees Unify MCP Server is a Claude marketplace connector through which an AI agent can manage feature flags and their targeting on CloudBees Unify, a DevSecOps platform. Among the feature flag tools on its listing are these five:

- `flag_approval_requests_list`
- `flag_configuration_conditions_set`
- `flag_configuration_get`
- `flag_serve_to_target_group`
- `flag_target_groups_add`

Each name starts with the prefix `flag_`, which the connector's custom property tools share.